Before approving a payment or acting on a claim, a user facing suspicious results can have them investigated first. The Claude marketplace offers a skill described for exactly that use. It is called what-if-the-detective-built-this, and it comes packaged inside the plugin "What If the Detective Built This," which claude.com credits to an author named Lex.